Comparing actuals with the previous year, a plan or a forecast can begin with a selection of data in Excel. The Zebra BI plugin for Claude converts such a selection into a Zebra BI chart or table drawn in IBCS notation, using green and red to mark the variances between the figures. This capability is the plugin's excel-visual skill.